`bash_code_execution_tool_result` is the response block type where the Claude API's code execution tool reports the IDs of files Claude saved to its output directory. When the block's `content.type` is `bash_code_execution_result`, each entry in that result's `content` list has a `file_id`. This Python SDK function collects them from a Messages API response:

```python
def extract_file_ids(response: Message) -> list[str]:
    file_ids: list[str] = []
    for item in response.content:
        if item.type == "bash_code_execution_tool_result":
            content_item = item.content
            if content_item.type == "bash_code_execution_result":
                for output_block in content_item.content:
                    file_ids.append(output_block.file_id)
    return file_ids
```